**I supervise a law school clinic. Am I right that the client-letter skill expects even a simple client letter to clear review before it goes out?**

That's right. The client-letter skill in the legal-clinic plugin of Anthropic's claude-for-legal repository treats sending a letter to a client as a consequential action. Its gate is the supervision workflow described under `## Supervision style` in the clinic's config file, `~/.claude/plugins/config/claude-for-legal/legal-clinic/CLAUDE.md`. That gate is reinforced by what the skill calls the Part 0 role check, which confirms that a licensed supervising attorney owns the clinic setup. In the skill's words, "every letter clears review before it leaves the clinic."